Before her team adopts a new development tool, Hannah, an engineering manager, writes a short summary of what the vendor gathers from its use. The tool under review is the Claude Agent SDK, which lets developers programmatically build AI agents with Claude Code's capabilities.

When a developer uses the Claude Agent SDK, Anthropic collects feedback, which includes the following:

- Usage data, such as code acceptance or rejections.
- Associated conversation data.
- User feedback submitted via the `/bug` command.

Hannah lists all three in her summary, so her developers know that the collection covers more than what they submit through `/bug`. For how the data is used, she links Anthropic's data usage policies at https://docs.anthropic.com/en/docs/claude-code/data-usage.